The `context: Context` parameter turns a tool in the Python SDK for the Model Context Protocol (MCP) into one that can report logs and progress. Such a tool is an async function, and it awaits `context.info()` and `context.report_progress()` between the steps of its work, so the client hears from it before the result is returned.

```python
@mcp.tool(name="research", description="Research a given topic")
async def research(
    topic: str = Field(description="Topic to research"),
    *,
    context: Context
):
    await context.info("About to do research...")
    await context.report_progress(20, 100)
    sources = await do_research(topic)

    await context.info("Writing report...")
    await context.report_progress(70, 100)
    results = await generate_report(sources)

    return results
```